Bookings at a dental clinic's scheduling assistant depend on a Python function that checks open appointment slots. Under the Claude Agent SDK it carried the `@tool` decorator (`tool()` in TypeScript), and the SDK called it whenever the agent asked. After the move to Claude Managed Agents (beta), the developer wonders who calls it now.

The answer is the clinic's own code. The function is declared on the agent as a `{"type": "custom", ...}` tool, and it keeps executing in the clinic's process, just as before. What disappears is the automatic dispatch. When the agent wants slot data, the session emits an `agent.custom_tool_use` event. The client has to read that event, run the function itself, and send back a `user.custom_tool_result` event holding the output. Each such event needs its own explicit reply.